Amara teaches an evening programming class and sets up Claude Code on her desktop at home. The option to archive a session from the session picker is absent on day one and present on day two, though she changed nothing. She wants to understand why before her students ask.

Archiving a session from the picker is a flag-gated feature, meaning Claude Code turns it on through feature flags that it fetches from Anthropic. When Claude Code fetches the flags during a session, it saves them on that machine. A feature missing from the first session is then available at the next start there.

Because the flags are saved on the machine, a fresh install on a classroom computer has its own first session. Amara tells students to expect this, and notes that an environment wiped before every run counts as a first session each time.